A paralegal named Tobias has been told that only one person in his firm's Claude Enterprise organization can request a data export, and he has been emailing partners one by one to find out who that is.

The person he needs is the Primary Owner, the single holder of that role in a Claude Team or Enterprise organization. Members can usually check who it is in Settings > Account. There is one exception: if the organization has set an internal help contact, Settings > Account shows that contact instead. Tobias opens the page and sees the firm's help contact. That name should not be mistaken for the Primary Owner, because setting a help contact doesn't change who holds the role. His next step is to ask the contact who the Primary Owner is.